**Avoiding a separate process for Claude's custom tools in Python**

A developer who wants to give Claude a Python function as a tool, without running an extra server process, can keep that tool inside the application. Doing so removes subprocess management and the inter-process communication overhead on each tool call. It also leaves one Python process to deploy rather than several, puts all code in one process for debugging, and keeps type safety through direct, type-hinted function calls. The Claude Agent SDK for Python offers these five benefits over external MCP servers through in-process SDK MCP servers, built with `create_sdk_mcp_server` and used with `ClaudeSDKClient`.